`/code-review ultra <branch>` in Claude Code fetches the base branch from origin before comparing if that branch isn't in your clone. When the fetched branch still has no merge-base (shared commit) with your work and the ultrareview is refused, the `Could not find merge-base` error carries this hint:

```text
<branch> was fetched from origin but shares no history with HEAD. If another branch is your real base, pass it explicitly (`/code-review ultra <branch>`)
```

If Claude Code can't tell whether your clone is shallow, it suggests `git fetch --unshallow origin` instead.